An engineering lead, Sofia, wants her own coding sessions, and later those of her twelve developers, to go through the company's Google Cloud project.

Claude Code (version 2.1.307 or later) connects to Claude Models on Google Cloud (Anthropic managed) through three variables in the `env` block of the user settings file, `~/.claude/settings.json`:

```json
{
  "env": {
    "CLAUDE_CODE_USE_ANTHROPIC_GOOGLE_CLOUD": "1",
    "ANTHROPIC_GOOGLE_CLOUD_PROJECT": "my-project-id",
    "ANTHROPIC_GOOGLE_CLOUD_WORKSPACE_ID": "wrkspc_01AbCdEf23GhIj"
  }
}
```

The first variable directs model requests to this service. The other two name the project and workspace, so she fills in her real IDs. If the file already exists, she keeps its other settings and adds the variables to its `env` block, creating that block when there is none. A missing file gets created with the content above.

For the team, the identical `env` block goes in a managed settings file on each developer's machine.